An amateur-astronomy logbook streams Claude's descriptions of observing sessions and saves the reply headers next to each entry. Its save function first checks that it was given an `httpx.Headers` object, and under the `anthropic` Python SDK 1.x that check no longer passes.

On both raw and streaming responses, 1.x returns `.http_response`, `.headers` and `.url` as types from `httpx2`, the maintained fork of `httpx`. Their attributes are unchanged, so lookups such as `raw.headers["request-id"]` behave as before. What has to move is any type check or annotation that names the old class:

```python
import httpx2

raw = client.messages.with_raw_response.create(...)
isinstance(raw.headers, httpx2.Headers)          # was httpx.Headers
isinstance(raw.url, httpx2.URL)                  # was httpx.URL
isinstance(raw.http_response, httpx2.Response)   # was httpx.Response
```